Last week Mei, an administrator at a hospital supply firm on the Claude Enterprise plan, built a custom role for temporary staff and switched off its permission to use Claude in Slack. Today a temp asked Claude to draft an email and got a full answer.

Nothing is broken. In Claude Tag, the Claude app in Slack, the **Claude Tag in Slack** capability on a role does nothing until the organization-wide toggle **Restrict to roles with Claude Tag access** is on. While that toggle is off, which is its default, every member can use Claude Tag whatever their role grants.

An Owner of the Claude organization fixes this by going to **Claude's access > Channels > Slack**, opening the **Advanced** tab, and turning on **Restrict to roles with Claude Tag access** under **Access**. From then on the capability setting on Mei's custom role takes effect.